**`CLAUDE_CODE_PLUGIN_DIRS` in Claude Code**

`CLAUDE_CODE_PLUGIN_DIRS` is an environment variable that tells Claude Code which plugins to load when the `--plugin-dir` command-line flag can't be added to the session. A plugin is a directory of skills, agents, hooks, and MCP servers that Claude Code loads as one unit. The variable holds the absolute paths of those plugins, and it needs Claude Code v2.1.280 or later. Two limits apply: it cannot be set from project or local settings, and managed settings are able to switch off both this variable and `--plugin-dir`.